Summarizing reporting status and identifying missing submissions in a portfolio are uses listed for a Claude plugin that connects to permission-aware monitoring and reporting data. Its reporting tools are `reporting_entity_status`, `reporting_period_summary`, and `reporting_reminder_targets`. Alongside them sit two team tools, `users_list_cluster_team` and `users_list_entity_team`. The plugin that supplies all five is Lumonic, available through the Claude marketplace.